Claude Fable 5's safety classifiers, in place at the June 9, 2026 launch, ran at two points: on the request and during response generation. A decline from a classifier reached the caller through the Messages API as `stop_reason: "refusal"`. Developers could opt in to the `fallbacks` parameter, which re-ran a refused request on another model and billed it at that fallback model's rates. The parameter was in beta on the Claude API and Claude Platform on AWS, and the Message Batches API did not support it.